Tomasz builds software for a language-tutoring company, and his Linux program joins video lessons. The tutors have asked him for a written record of what was said, ideally appearing where they can read it. He wants to know what order the pieces go in.

The Zoom plugin, a partner-built Claude plugin in Anthropic's knowledge-work-plugins GitHub repository, has a Video SDK skill whose Linux transcription example lays out a typical pattern in three steps. First, capture raw audio per user, if that is supported. Second, feed the audio to ASR, which stands for automatic speech recognition and turns speech into text. Third, post the results back via chat or an external UI.

That third step is optional. Tomasz could send the text into chat, show it in a separate interface for tutors, or skip posting it back. He should first check whether per-user raw audio capture is supported.